The Google Cloud console is the entry point to the Claude Console for Claude Models on Google Cloud (Anthropic managed). Among the predefined IAM roles (`roles/claude.admin`, `roles/claude.user` and `roles/claude.viewer`), only `roles/claude.admin` can open it. Programmatic administration is narrower than on the Claude API, as most of the Admin API is not offered on this platform. For a task that both the Console and the API or `ant` CLI can perform, use the API or `ant`.